**Between my function returning and Claude reading the result, is there a hook?**

*My scraper tool sometimes errors and sometimes returns messy HTML. I'm on the Claude SDK tool runner and want to deal with both cases.*

There is, and it covers both. The tool runner (beta) lets your code act on a tool result before it returns to Claude. Get hold of it with `generate_tool_call_response()` or `generateToolResponse()`, depending on your SDK.

For the failures, inspect the result and either stop the run early or handle the error yourself. For the messy HTML, mutate the result: transform the output into something cleaner before it goes back. The same modification point is where you can add `cache_control` for prompt caching. These hooks are SDK helpers, not API parameters.